`resumption`, when enabled together with the `resumption-2026-10-08` beta, means that a reply on an Anthropic Ruby SDK message thread can stop before it is complete. A message thread is the beta helper that keeps the conversation on the server. To resume the reply, call `send_message` with no messages. The exception is a reply at which a runner from `thread.tool_runner` stopped: call `thread.tool_runner` again instead, and repeat any `add_tools` and `remove_tools` on the new runner.

```ruby
reply = thread.send_message # resumes the incomplete reply
```